**A dropped remote session behind several hops**

A site reliability engineer on a Mac reaches his build server through several intermediate machines, known as jump hosts, and one of them asks for a one-time code. When his train entered a tunnel, his Code session in Claude Desktop used to redial that host again and again.

Claude Desktop v5.1231.0, released 2026-11-10, changed this for SSH sessions on Mac and Linux behind several jump hosts. Once a jump host has asked for a password or code in this version, a dropped session no longer redials it over and over. It retries rarely and tells the user to sign in.

The condition matters after updating: the calmer behavior begins only after the host has prompted him in this version. When the notice appears, he signs in.